A sales director at a logistics software company has won a promising account and wants one more feature squeezed into the quarter. The product manager, Tomás, opens Anthropic's product-management plugin and types:

```
/roadmap-update add a bulk label export feature this quarter
```

The roadmap-update skill behind that command tells Claude that whenever a user asks to add something, it should always ask what comes off or moves. The skill phrases the question as "What comes off?" and gives its reason in one line: "Roadmaps are zero-sum against capacity." A team has a fixed amount of working time, so a new item takes its share from something already planned.

Tomás therefore needs an answer ready, either an item to drop or an item to push later, before the export feature gets its place.